Mr. Lindqvist teaches algebra and is curious about a tempting wrong answer on a check he generated. He searches the teacher guide for the textbook or study the mistake came from and finds no name.

That absence is what the k12-check-for-understanding skill in anthropics/k12-teacher-skills calls for. When the connector is available, the skill pulls research-grounded student errors and instructional guidance from the Learning Commons Knowledge Graph through `find_misconceptions_for_standard`. Under the data-use guardrail in its SKILL.md, it tells Claude not to name any of the sources behind that material. The rule treats publishers, curricula and research datasets alike. It covers both of the skill's output files and every chat message, so the chat is no exception for Mr. Lindqvist.